**Constrained or open-ended: the question that selects a grader**

Before grading a Claude application's outputs, ask how many forms a good answer can take. A ticket label from a closed set has few, while a written explanation has many. That shape determines which grader really measures quality, and among those that do, the least costly is preferred. Low cost does not justify using code for a property that needs judgment. In roughly ascending cost, the candidates are a programmatic check, a pairwise blind comparison, a model-graded pointwise rubric and a human spot-check.